**`client.organization.rbacGroups.create` and `.list` (Anthropic TypeScript SDK)**

`client.organization.rbacGroups.create` makes a new RBAC (role-based access control) group by sending POST /v1/organizations/rbac_groups, and it returns an `RBACGroup`. `client.organization.rbacGroups.list` lists RBAC groups by sending GET /v1/organizations/rbac_groups, and it returns an `RBACGroupsPageCursor`. Each method takes a parameters object as its only argument.

```ts
client.organization.rbacGroups.create({ ...params }) // -> RBACGroup
client.organization.rbacGroups.list({ ...params })   // -> RBACGroupsPageCursor
```